**The `mcp_servers` parameter**

`mcp_servers` is an optional array in the beta Messages API that lists the MCP (Model Context Protocol) servers to use in a request, up to a maximum of 20. Every entry has `type: "url"`, a `name` and a `url`. Two fields are optional: `authorization_token`, a string, and `tool_configuration`, an object that can hold `allowed_tools` (an array of strings) and `enabled` (a boolean).

```json
"mcp_servers": [
  {
    "type": "url",
    "name": "example-server",
    "url": "https://example.com/mcp",
    "authorization_token": "<token>",
    "tool_configuration": {"enabled": true, "allowed_tools": ["<tool-name>"]}
  }
]
```